**Q: Claude ran `git worktree add` in the shell and my WorktreeCreate hook stayed silent. Shouldn't it catch every new worktree?**

No. In Claude Code, WorktreeCreate covers worktrees that Claude Code creates itself, for example through `claude --worktree` or the `EnterWorktree` tool. A worktree that Claude adds by running `git worktree add` through Bash doesn't trigger it. To inspect or block that command, add a `PreToolUse` hook, an event that fires on tool calls, and give it the `Bash` matcher. The script path below is a placeholder for your own:

```json
{
  "hooks": {
    "PreToolUse": [
      {
        "matcher": "Bash",
        "hooks": [
          {
            "type": "command",
            "command": "/path/to/check-worktree-command.sh"
          }
        ]
      }
    ]
  }
}
```